Ingrid plans next year's tooling changes for several client companies. She wants to know whether their developers will start seeing vendor-supplied procedures in their coding assistant without anyone flipping a switch.

The feature is MCP skills in Claude Code: skills that come from Model Context Protocol (MCP) servers. On January 21, 2027, MCP skills turn on by default for Team and Enterprise members who sign in with `/login`. Before that date, they are off for those members until the organization turns them on.

There is an exception. The default stays off for organizations with a compliance setting such as HIPAA, zero data retention, or customer-managed encryption keys. Ingrid notes each client's plan, its sign-in method, and whether any such setting is already in place, which tells her whose default changes on January 21.